`/legal-clinic:build-guide`, in Anthropic's legal-clinic plugin, is reserved for supervising attorneys. Its first step is to read the Role under `## Who's using this` in `~/.claude/plugins/config/claude-for-legal/legal-clinic/CLAUDE.md`, and it stops if that role is not "Supervising attorney." Its message tells a supervisor to set the role through `/legal-clinic:cold-start-interview`. A student is told to run `/legal-clinic:ramp` to onboard, or to ask their supervisor to author a guide for the clinic.